**Q: What happens in Claude Code if a tool call comes back with an absurdly long name? Does that poison the conversation?**

Not on v2.1.281 or later. The Claude API accepts at most 200 characters for the name of a tool call in the conversation history, and it rejects a request that carries a longer one:

```text
API Error: 400 ... tool_use.name: String should have at most 200 characters
```

Claude Code avoids that rejection by cutting the name to 200 characters at two points: when the response arrives and when it loads a saved conversation. The call then fails with a `No such tool available` tool error, and the conversation continues without the API error.